A network engineer is replacing a switch on Saturday morning and wants one noisy Grafana alarm quiet for two hours, with the option to end the quiet period early. The grafana-api skill's reference in `anthropics/claude-tag-plugins` calls for a silence. Silences are listed with GET and created with POST at `/api/alertmanager/{am}/api/v2/silences`, where `{am}` is `grafana` or an external Alertmanager datasource UID. Timestamps are RFC-3339:

```json
{
  "matchers": [{"name": "alertname", "value": "X", "isRegex": false, "isEqual": true}],
  "startsAt": "2025-03-01T08:00:00Z",
  "endsAt": "2025-03-01T10:00:00Z",
  "createdBy": "network-team",
  "comment": "Switch replacement"
}
```

If the work finishes early, he expires the silence with `DELETE /api/alertmanager/{am}/api/v2/silence/{id}`, and GET on that path fetches it. The path for one silence uses the singular `silence`, while the list and create path uses the plural.